An automated setup for Enterprise Frontier Safeguards (EFS, beta) customer-owned storage may need to know which of four states a bucket is in: `draining`, `active`, `available`, or `pending_configuration`. Bear in mind that `active` may be reported while no objects have arrived yet. The Admin API keeps the state on Anthropic's record of the bucket, called an External Storage, and in Python you read it from `storage.status.type`:

```python
client = anthropic.Anthropic()
storage = client.beta.organization.external_storage.retrieve(
    "estrg_01SDCCSbTxrXDpWc1phhtcfK"
)
print(storage.status.type)
```